An unexpected edit shows up in an agent's saved notes, and you need its author. Claude Managed Agents memory stores (public beta) keep an immutable snapshot of each change, called a memory version, and every one names the actor responsible. The field to read is `created_by`, an actor object whose `type` is `session_actor`, `api_actor` or `user_actor`. In the Python SDK:

```python
for v in client.beta.memory_stores.memory_versions.list(store.id, memory_id=mem.id):
    print(v.id, v.operation, v.created_by)
```